AI Fluency for Scientists (beta) on Claude Academy is organized into six sections, in this order: Lay the groundwork; Give AI the context and goals it needs; Build good habits for working with AI; Learn to work agentically; Find the edge of Claude's evolving capabilities; and Set benchmarks for the progress that matters to you.